Four topics are covered by the controls that Claude Enterprise admins can review for Claude in Excel, Word, PowerPoint, and Outlook: Microsoft Purview sensitivity labels, code execution, whether Claude is able to work across Office apps, and who has access to Claude for Microsoft 365. Together these make up the Claude for Microsoft 365 controls that Anthropic, in its Claude changelog on December 16, 2026, said the security center now shows.